**Desktop extensions for self-built local tools**

A desktop extension is the connection type for something a developer built that runs locally. Connected this way, the tool is available to Claude in Claude Desktop and Claude Code, and not on web or mobile. Guidance for builders is split by type: the MCPB guide covers building local connectors, and the connector building docs cover building remote ones.